**Contractors are joining us on Claude Models on Google Cloud (Anthropic managed) and shouldn't be able to reach our production resources. New workspace for them, right?**

A new workspace won't do it. IAM roles on this platform are granted per Google Cloud project and cover all of its workspaces, so a second workspace in the same project doesn't block access. When people or services must not reach certain resources, keep those resources in a separate Google Cloud project.

Budget some setup time for the split. Every project has its own Anthropic organization, so you repeat the account setup for Claude Models on Google Cloud (Anthropic managed) in each project, beginning at step 2, enabling the services.